This month's deposit looked smaller than Aiko expected. She is a translator paid through Remote, and she wants to see what was taken out and how the amount compares with earlier pay.

The skill that fits is `remote-payroll-and-payslips`, part of the Remote.com plugin for Claude. It lets people view payslips, salary history and payroll breakdowns in Remote, and it serves employees as well as employers, so Aiko's finance lead could use it too. The skill is meant for when a user mentions topics such as payslips, pay stubs, paychecks, salary, net pay, deductions or payroll periods. Asking in Claude Code about her net pay and deductions is therefore the kind of request it was written for.